Mei, an IT administrator at an architecture firm, needs to check how much traffic a design team's workspace is allowed. She asked around for an Anthropic key, but her firm uses Claude on Google Cloud (Anthropic managed) and everyone works with `gcloud`.

For List Workspace Rate Limits on Google Cloud (Anthropic managed), the request is authenticated with a Google Cloud access token instead of an Anthropic API key. The token goes into the `Authorization` header as a bearer token, produced inline by `gcloud`:

```bash
-H "Authorization: Bearer $(gcloud auth application-default print-access-token)"
```

The shell runs `gcloud auth application-default print-access-token` first and substitutes its output after `Bearer`. On `api.anthropic.com` the same header holds `$ANTHROPIC_API_KEY`, so the header's shape is familiar while its value differs. Mei adds this line to a request for `https://claude.googleapis.com/v1/projects/$ANTHROPIC_GOOGLE_CLOUD_PROJECT/locations/global/claudeOrganization/invoke/v1/organizations/workspaces/$WORKSPACE_ID/rate_limits`.